A tool that keeps a Claude Enterprise group's roster current needs three Admin API requests: one to see who is in, one to put someone in, and one to take someone out. It can only change groups created directly, because an identity provider manages the membership of `scim` groups and both write requests fail there with 400. Seeing and adding are `GET` and `POST` (sending `user_id`) on `/v1/organizations/rbac_groups/{rbac_group_id}/members`. Taking someone out is `DELETE` on that path with `/{user_id}` appended.